The Zoom plugin in `anthropics/knowledge-work-plugins` is packaged first as a Claude plugin and is released under the MIT license. It also includes a file named `AGENTS.md`, intended for agent ecosystems that use a repo-level discovery file. The reusable core of the plugin remains the `skills/` tree together with the `SKILL.md` files inside it.